**Q: New admin on Claude Enterprise here. Where do I see how my engineers are using Claude Code, and can I pull it into our own dashboard?**

For viewing, open Analytics in the Claude admin panel, where Claude Enterprise reporting is available. For your own dashboard, use the Claude Enterprise Analytics API, which gives programmatic access to three kinds of data:

- per-user engagement metrics
- Claude Code activity, namely commits, pull requests and lines of code
- usage and cost data

If your organization came over from Claude Console, create a new API key in the Enterprise organization for this, since Console keys don't carry over.